Two teams at a Claude Enterprise retailer each wrote a poller for plugin data. Tomás, who owns one of them, planned for 300 marketplace lookups a minute and assumed the other team's traffic was counted separately.

That assumption is wrong. Get Plugin Marketplace (`GET /v1/organizations/plugin_marketplaces/{marketplace_id}`) in the Claude API has a rate limit of 300 requests per minute, and the limit applies to the organization in which the key was created. For a key that has no organization of its own, the parent organization's limit is the one that counts. The same 300 per minute is shared across every Plugins API `GET` request and every validation request. So when both teams' keys were created in the same organization, their reads and validations draw on one allowance, and Tomás needs to agree on a split with the other team.